A freelance consultant builds small writing assistants for nonprofits, such as grant summary helpers and donor letter drafters. She has read the Claude-specific guidance and now wants something broader: how to think about writing good prompts as a skill, which she could also share with clients who edit prompts themselves.

Anthropic publishes a blog post for that purpose. It deals with general prompt engineering craft beyond Claude-specific techniques, and it covers best practices for prompt engineering at this address:

```
https://claude.com/blog/best-practices-for-prompt-engineering
```

The post sits alongside a different resource with a similar name. "Prompting best practices" in the Claude Platform documentation is the living reference for Claude prompting techniques, including model-specific tuning guidance for the latest models, and remains the starting point. The consultant would use that page when tuning a Claude prompt and the blog post when studying the general craft.